A developer building a question-answering tool on Claude argues with a teammate about whether the order of reference passages matters. The teammate says that once a fact is somewhere in the prompt, its location is irrelevant, and asks for evidence to the contrary.

There is research to point to. In 2023, researchers at Stanford tested what happens when a key fact is placed at different positions within a long context window, which is the span of text a language model works from. Accuracy was highest when the fact appeared at the very beginning or the very end, and it dropped by more than 30% when the fact was buried in the middle. That figure describes the Stanford test rather than any particular Claude model version. For their Claude prompts, the pair should treat placement as a design decision and keep critical material near the edges.